**Sevenfold or tenfold: picking a first advisor cap**

A tenfold cut in advice length (to about 370 to 480 tokens) came with truncation on about one call in ten in Anthropic's hard reasoning benchmark. A sevenfold cut (to about 630 to 840 tokens) came with near-zero truncation and no detectable loss of quality. Those results correspond to caps of 1024 and 2048. Each configuration had 40 samples and accuracy gaps stayed within noise, so your own testing is still needed. The recommended starting point for the beta advisor tool (`advisor_20260301`, Claude Messages API) is `max_tokens: 2048` on the tool definition.